Priyanka, a site reliability engineer, has had a nightly review agent running for two days and wants spending limits that match her repository rather than guesses. She also plans to paste the logged costs into a finance spreadsheet.

Her agent is the Claude Cookbook's scheduled repository reviewer, a Python recipe on the Claude Agent SDK. Each run's summary line includes a `cost_usd` figure. Watching that figure across a few cycles shows which ceilings fit. She then sets them in `scheduled_review.py`: `FIRST_RUN_BUDGET_USD` for the baseline review and `FOLLOW_UP_BUDGET_USD` for each later run.

The spreadsheet plan needs a caution. `cost_usd` is a client-side estimate, not billing data, so it suits sizing caps but is not the amount billed. After a session crash, the `REVIEW-RUN-INCOMPLETE` line can also print `cost_usd=0.0000`, which means the cost is unknown rather than zero.